**Can I strip empty thinking blocks before resending?**

*I'm tidying the history in my Claude Messages API tool loop. Claude's tool-calling response has a thinking block with no text in it, so dropping it seems harmless. Is it?*

Leave it in. During tool use the `thinking` block is required in the follow-up request even when its `thinking` string is empty. It belongs in the `assistant` message together with the `tool_use` block, which is Claude's tool call:

```json
{
  "role": "assistant",
  "content": [
    { "type": "thinking", "thinking": "", "signature": "EosnCkYICxIMMb3L" },
    {
      "type": "tool_use",
      "id": "toolu_01T1x1fJ34qAmk2tNTrN7Up6",
      "name": "get_weather",
      "input": { "city": "San Francisco" }
    }
  ]
}
```

Copying the response's `content` array into that message carries both blocks back, with the `signature` included.